**Logging library for a Kotlin MCP server**

A logging library that writes to stderr (standard error) or to files is the recommended way to log from a Model Context Protocol (MCP) server written in Kotlin. Both destinations keep log text away from standard output. This matters for STDIO-based servers, where anything written to stdout, such as the output of `println()`, corrupts the JSON-RPC messages and breaks the server.